Marcus, a tooling engineer, sometimes sees a Claude Code request go out and nothing at all come back. He wants to decide for himself how long Claude Code waits for the very first sign of an answer, and he has been timing it with a stopwatch and cancelling by hand.

`CLAUDE_STREAM_FIRST_BYTE_TIMEOUT_MS` sets exactly that wait. It is the deadline, in milliseconds, for the first response byte of a streaming request. For a one-minute deadline:

```bash
export CLAUDE_STREAM_FIRST_BYTE_TIMEOUT_MS=60000
```

The variable requires Claude Code v2.1.242 or later. It is unset by default, in which case Claude Code picks the deadline itself. On a connection where the first-byte deadline runs, Claude Code aborts the unanswered request at the deadline and re-sends it within the retry budget. Marcus should copy the name carefully, since it begins with `CLAUDE_STREAM_` and not `CLAUDE_CODE_`.